**Q: When I paste a claude.ai artifact link into Claude Code and Claude fetches it, when should I expect an artifact permission prompt?**

That depends on the session's network access. Claude Code 2.1.286 (September 30, 2026) made the WebFetch tool ask the same questions for claude.ai artifact links as the Artifact tool's read:

- With the session's network access on, there was no artifact prompt.
- With it off, there was one prompt per artifact.

The release added a caveat for auto mode: an auto-mode yes no longer counted where only you can answer. In those cases the approval has to come from you. Because the two tools were aligned, the artifact questions are the same whether Claude reads the link through WebFetch or the Artifact tool.